Cold outreach, as defined by the outreach-composer skill in Anthropic's Small Business plugin, is a sequence of 4 messages over 3 weeks, each with a maximum word count called a ceiling. Message 1 goes out on day 0 and gives the trigger: why them, why now, and one small ask, in at most 120 words. Message 2, on day +4, cites a comparable result from a similar customer with a specific number (60 words). Message 3, on day +11, offers something useful and asks nothing (80 words). Message 4, on day +21, closes out cleanly, says the sender will stop, and leaves the door open (40 words).